**Collecting Claude Code survey ratings in your own OpenTelemetry collector**

Blocking nonessential traffic in Claude Code disables the session quality survey, which an organization may still want if it gathers ratings in its own OpenTelemetry collector. The survey can be restored so that ratings reach that collector and no other destination. Doing this does not bring back the follow-up question about sharing a session transcript, and no other Anthropic-bound feedback traffic resumes. The setting that restores the survey is:

```
CLAUDE_CODE_ENABLE_FEEDBACK_SURVEY_FOR_OTEL=1
```